An agent supporting an invoicing tool wrote to engineering that "some customers are having trouble with exports." A week has passed and nothing has moved. She cannot see why a real problem is being ignored.

Her message gave no measure of the damage. The first best practice in the customer-escalation skill, part of Anthropic's customer-support plugin, reads: "Always quantify impact — vague escalations get deprioritized."

The skill names the dimensions to quantify where possible. Breadth is how many customers or users are affected and whether the number is growing. Depth is whether they are blocked or inconvenienced. Duration is how long the problem has lasted, and revenue covers the ARR at risk and any pending deals. Reputation and contractual obligations are dimensions too. One of the skill's own example commands already carries a count:

```
/customer-escalation Data export is missing rows — 3 customers reported this week
```